**Updating a mid-conversation system message already sent**

Mid-conversation system messages (`role: "system"` entries in `messages` on the Claude Messages API) are changed by appending a newer one, not by touching the old one:

```json
{ "role": "system", "content": "Update: keep replies under 100 words instead of 50." }
```

Editing or removing the earlier message invalidates the prompt cache from its position onward. Models with preserved thinking add a second consequence: each thinking block after the changed message is invalidated, and the request can be rejected with a 400 error.